The test-local-changes component of the Qlane plugin, listed in the Claude marketplace, tests uncommitted local changes before a pull request is opened. It works in two steps. First it asks Qlane to plan what should be tested for the current diff, the set of changes the developer has made. Then it exercises the planned cases against the running app, driving the browser to do so.